**We still support MCP logging on both our server and our client. What good practices apply to each side?**

The Model Context Protocol (MCP) sets recommendations for servers and options for clients. Servers SHOULD rate limit log messages, include relevant context in the `data` field of each notification, use consistent logger names, and remove sensitive information. Clients MAY present log messages in the UI, implement log filtering or search, display severity visually, and persist the messages. The server items are expected practice, while the client items are entirely your choice. Since Logging is deprecated as of protocol version `2026-07-28`, existing implementations like yours SHOULD also migrate to `stderr` for stdio transports or to OpenTelemetry for structured observability.